An engineering manager noticed that some AI jobs run far longer than expected, using runner minutes and tokens. His workaround has been to watch the pipeline page and cancel slow jobs himself.

Claude Code for GitLab CI/CD, in beta and maintained by GitLab, can be bounded in two ways that measure different things. The Claude Code flag `--max-turns`, added to the `claude` command, limits the number of back-and-forth iterations. GitLab's job-level `timeout` keyword limits total job execution time; it is a key in `.gitlab-ci.yml`, not a flag of `claude`:

```yaml
claude:
  stage: ai
  timeout: 30m
  script:
    - claude -p "Review this MR"
```

Setting appropriate values for both is a recommended way to optimize costs. Flags may vary by version of `@anthropic-ai/claude-code`, and `claude --help` in the job shows which are supported.